**Q: I thought HIPAA readiness on Claude Enterprise was switched on automatically for every customer. Is that wrong?**

Yes, that's a misunderstanding. On the Claude Enterprise plan, HIPAA readiness is something an organization enables, and it is limited to eligible organizations. An eligible organization can turn on a HIPAA-ready configuration and accept a BAA (Business Associate Agreement) from organization settings. Having the Enterprise plan is therefore not the same as having the configuration enabled or the BAA accepted. How you bought the plan doesn't affect availability: HIPAA readiness and the BAA are available on both self-serve and sales-assisted Enterprise plans.